**Workflow run lifetime in Claude Managed Agents**

The run lifetime limits how long a workflow run lasts in Claude Managed Agents (beta), where a workflow run is the execution of a program that an agent writes to coordinate other agents. The default is 24 hours, and the agent can set a different lifetime. No event tells the client which lifetime the agent set. At the limit, the run ends with `timeout_error`. Pausing doesn't stop the clock, so a run can reach its lifetime and end with `timeout_error` while it is paused.